Suppose a TypeScript client for Claude Managed Agents (a beta API in the SDK) serves real users, and some tool calls either wait for a person to approve them or run longer than 325 seconds. A simple streaming loop falls short there: it doesn't handle dropped streams or restarts, and it stops on a tool error or a failed send. For such a client, start from the reference custom tool loop, which handles all of those cases.